A coding service runs scripts submitted by outside users and also runs its own internal maintenance jobs, all through agents on Claude Managed Agents with `config.type: "self_hosted"`. The submitted scripts are untrusted and should be separated from the internal jobs. A single shared workspace and environment is the wrong layout here. Give the outside submissions one workspace and one environment, and give the internal jobs another pair. The pattern, which the customer must implement when running untrusted code, is one workspace plus one environment per trust boundary.